An application that has Claude act as a named persona needs that persona to stay the same from one response to the next, and the developer has to prompt for this on purpose. The work has two parts. First, the role is defined in the system prompt. Second, Claude is prepared in advance for scenarios it may meet. Together these are the techniques for keeping Claude in character in role-based applications on Claude Platform.